**`file_text`: a whole file in one JSON string**

`file_text` is the parameter of the `create` command, in Claude's text editor tool (`str_replace_based_edit_tool`, Messages API), that holds the new file's content. It is a single string, and line breaks appear as `\n` in the JSON. This `input` writes a Python `unittest` module to the `path` `test_primes.py`:

```json
{
  "command": "create",
  "path": "test_primes.py",
  "file_text": "import unittest\nimport primes\n\nclass TestPrimes(unittest.TestCase):\n    def test_is_prime(self):\n        self.assertTrue(primes.is_prime(2))\n        self.assertTrue(primes.is_prime(3))\n        self.assertFalse(primes.is_prime(4))\n\nif __name__ == '__main__':\n    unittest.main()"
}
```